**Giving Claude access to an agency's own system in Claude for Government**

An agency that wants Claude to reach one of its own systems needs three things ready: a name for the connection, the server's address, and a choice of how Claude will authenticate. The tool list comes either from asking the server directly with Discover tools or, if the server is unreachable from the administrator's browser, from entering tool names by hand one step later. In Claude for Government, the flow starts by selecting Add connector on the Connectors card.